**Paths that Claude Code refuses from a WorktreeCreate hook**

The path returned by a WorktreeCreate hook is checked before Claude Code uses it as a worktree. Two kinds are refused: an absolute path containing `.` or `..` segments, and any path that passes through a symlink below the repository root. The error names the rejected component. Symlinks are a risk because one committed to the repository could redirect the worktree outside it. Have the hook return a normalized path that avoids symlinks inside the repository.